**Refresh failures where waiting is safe**

Some failed refreshes leave a customer's refresh token intact, and the right response is a delay followed by the same request. The minimum delay comes from the `retry-after` header; rate-limited responses without that header need your own backoff. For Linked billing in the Claude Platform OAuth beta, this applies to two answers from `auth.claude.com`: status `429`, and a `503` carrying both `retry-after` and a top-level `"type": "error"` in its body, called a `503` refusal. Without both marks, handle the `503` like other `5xx` responses, which allow one immediate resend.